Organizations on Claude's Enterprise plan were told to expect a new page for handling their skills, connectors and plugins "in the coming weeks," while Team plan organizations were already beginning to receive it. That ordering, Team first and Enterprise after, comes from a claude.com changelog entry listed for IT and admins. The feature being rolled out in this sequence was the Plugins page in Claude.